**Attractive, moderate or unattractive**

Attractive, moderate and unattractive are the three overall assessments that an FX carry trade can receive in the LSEG Financial Analytics Plugin. The verdict appears at the top of the report beside the carry-to-vol ratio, which is annualized carry over at-the-money implied vol. Tables beneath it carry the evidence: spot and forward pricing, the carry term structure, a snapshot of the volatility surface, and historical context. Claude follows this layout when running the `/analyze-fx-carry` command.